28 March 2007 is the cutoff for one GPL patent rule: arrangements made, or patent licenses granted, before that date are exempt. Otherwise a party may not convey a covered work while paying a third-party software distributor based on the extent of its conveying, if that distributor gives recipients a patent license, tied to the conveyed copies or to specific products containing the work, that excludes, prohibits or is conditioned on non-exercise of rights the License grants. Section 11 of the GNU General Public License v3.0, reproduced for FFmpeg 7.0.2 in the anthropics/skills THIRD_PARTY_NOTICES.md, calls such a patent license "discriminatory."